**I've built screenshot-and-click agents before. I assume Anthropic's browser use tool is the same control scheme, with file upload switched on from the start?**

Both halves of that assumption need correcting. The browser use tool, `browser_toolset_20260801`, keeps screenshot-and-click control but adds five capabilities on top of it:

1. element references
2. form input
3. tab management
4. download reporting
5. file upload

File upload is the one described as opt-in, so it is not active from the start and you have to choose to enable it. All of these capabilities apply to a browser that your application hosts, since Anthropic does not run the browser actions.